**Q: Can I run `/performance-review` from Adspirer Social Ads without it touching my campaigns? I assume it only reports.**

Your assumption holds. The `/performance-review` command in the Adspirer Social Ads plugin for Claude is read-only.

```
/performance-review
```

Running it produces a scorecard for your Meta (Facebook and Instagram) and TikTok campaigns. The scorecard compares results with the previous period, and it comes with the top problems and next actions. Because the command only reads, those next actions are presented to you and not carried out by `/performance-review` itself.